**What callback address do I give our sign-in provider? I'm adding our MCP server to Claude for Government with the pre-registered app option.**

Add Claude Desktop's redirect URI to the app's registration with your sign-in provider:

```
http://127.0.0.1:53280/callback
```

This applies to connectors whose authentication is **OAuth (pre-registered app)**, where each member signs in through an app you registered ahead of time. If your registration uses a different port, set **Callback port** in the connector wizard to match. If it uses `localhost` in place of `127.0.0.1`, set **Callback host** to match. Tenant administrators and organization owners open the wizard from **Settings > Config**, on the **Connectors** card, with **Add connector**.